A university IT engineer, Tomás, has an MCP server at `https://your-server.example.com/mcp` that lecturers connect to Claude as a custom connector. His Microsoft Entra ID app registration already has the default identifier `api://{client-id}`, so he assumes Entra knows the API, yet token requests from Claude keep failing.

The default `api://{client-id}` URI alone isn't sufficient. Claude fills the OAuth `resource` parameter, which names the service a token is for, with the full MCP server URL, path included. Entra issues a token when that value is listed under **Expose an API > Application ID URI** on the app registration that represents the protected API. In the app's manifest the same setting is called `identifierUris`. Tomás needs `https://your-server.example.com/mcp` listed there as an additional Application ID URI.